A software startup's head of finance has been handed an extra duty: getting the company ready for the auditors and keeping a record of which requirements still need attention. He wonders which part of Claude's Operations plugin handles this and what wording calls it up.

The answer is the `compliance-tracking` skill, whose job is to track compliance requirements and audit readiness. Its description in the Claude plugin marketplace lists trigger phrases, meaning words in a request that bring the skill into use. They include "compliance", "audit prep", "SOC 2", "ISO 27001", "GDPR", and "regulatory requirement". Three of these are general terms and three name a specific framework or regulation.

After adding the Operations plugin to Claude, he can write a request containing one of them, such as "Help me with audit prep", to trigger `compliance-tracking`.